To check which model a thread's agent is set to on Amazon Bedrock, and at what effort and speed, read the response from listing the session's threads. The sample from List Session Threads, in the beta Managed Agents API of the Claude API, gives the model ID `us.anthropic.claude-sonnet-5-5` in `id`, `{"type": "low"}` in `effort` and `"standard"` in `speed`, with an `inference_geo` field beside them. These four fields make up the `model` object, nested in the thread's `agent` object.